**Updates to a Claude Tag Bundle Domain are partial, so to flip a rule from allow to block I only need to send the new `action`, correct?**

Not quite. Update Bundle Domain, a beta Claude API endpoint, changes an existing allow or block rule on a Claude Tag Bundle:

```
POST /v1/organizations/claude_tag/bundles/{bundle_id}/domains/{domain_id}
```

You are right that updates are partial: any field you leave out stays unchanged, including fields inside `match`, and the Bundle Domain keeps its identifier. Changing `action` carries an extra requirement, though. A request that changes `action` must also send `ports`, `methods` and `path_patterns`, so a switch from allow to block needs those three alongside it.